**`handle_item()` as the replacement for `ant beta:worker run`**

`handle_item()` (TypeScript: `handleItem()`; Go: `HandleItem()`) is the `EnvironmentWorker` method that an SDK entrypoint calls inside a per-session sandbox for self-hosted Claude Managed Agents (beta). It reads the `ANTHROPIC_*` environment variables that a spawn script forwards, the same ones used with the CLI entrypoint. Put such an entrypoint in place of `ant beta:worker run` in two cases: the sandbox must serve custom tools, or it must use memory sync settings other than the defaults.